The `/comps` command in Anthropic's anthropics/financial-services repository tells Claude to clarify the purpose of a comparable company analysis before building it. It lists three questions. "What's the key question?" distinguishes among valuation, efficiency and growth comparison. "Who is the audience?" offers IC (investment committee), board or quick reference. "Do you have a preferred format or template?" checks whether the user already has a layout in mind. This clarification comes first among the tasks that follow loading the `comps-analysis` skill.